**Once Claude flags a post and we've acted on it, is there any reason to keep a record?**

There is. A recommended practice for running Claude content moderation in production is to analyze moderated content: keep track of which types of content your system flags. That record lets you identify trends and find areas where the system could improve. If your prompt follows Anthropic's examples, Claude's JSON response already includes a `categories` list naming the unsafe categories a message violated, such as `Hate` or `Privacy`. Recording those values gives you a way to see which types of content are being flagged over time.